The `result` field of `user.tool_confirmation` in Claude Managed Agents gets its value from client code. The usual TypeScript shape calls a function that the developer supplies, here named `approve()`, which either asks a person or applies the developer's own rule to the tool-use event:

```ts
await client.beta.sessions.events.send(session.id, {
  events: [{
    type: 'user.tool_confirmation',
    tool_use_id: event.id,
    result: (await approve(event)) ? 'allow' : 'deny',
  }],
})
```

When the client is running unattended, the decision should be `'deny'`.